**Our monorepo has several `.claude/` directories. Do saved workflows always land at the repo root?**

Not always. When you save a dynamic workflow (Claude Code's script for orchestrating subagents) to the project location, it goes into the closest `.claude/workflows/` directory that already exists between your working directory and the repository root. The root is used when none exists yet along that path. This lets you keep a workflow beside the package it applies to.

Loading follows the same path: Claude Code picks up project workflows from every `.claude/workflows/` between the working directory and the root. If more than one defines the same name, the one closest to your working directory runs.